**Q: Our team runs several claude-for-legal plugins. Which setup answers are shared between them, and which does each plugin keep to itself?**

According to the `product-legal` plugin's `cold-start-interview` skill in anthropics/claude-for-legal, nine items belong in the shared company profile at `~/.claude/plugins/config/claude-for-legal/company-profile.md`: practice setting, company name, industry, what the company sells, size, jurisdictions, regulators, risk appetite and escalation names. The skill says these should not be re-asked if the profile exists.

Plugin-specific questions stay with each plugin. The skill's examples are playbook positions, review framework, house style and supervision model. Your regulators are therefore a shared answer, while your review framework is a per-plugin one.